**A runbook for a music lesson planner's on-call engineer**

The team behind a music lesson planner wants an on-call page that says when a school must be reconnected. Schools pay through Linked billing (Claude Platform OAuth, beta) and approved `offline_access`, so each connection has a refresh token. Linking again means unlinking the school and having it approve again. These cases call for it:

- A refresh returned `invalid_grant`, or a failed refresh made you stop refreshing the customer. Rule out a suspension and a cause on your side first.
- A refresh token was lost or leaked.
- The response of the code exchange was lost.
- The refresh token is approaching its 1-year expiry.
- You changed your app's operator service account, and you use this customer's OAuth tokens.

The runbook should note that billing through the connection stops from the unlink until the new code exchange succeeds.